Each thread in a redesigned Claude project is, under the hood, a Claude Code cloud session that works on its own branch and its own copy of the repo. The project's coordinator, which directs the threads, keeps the work organized. Overlap is still possible, however: if any threads work on the same code, the overlap is resolved as a merge conflict, just like in any other pull request (PR).